An engineering firm uses Claude to draft design reviews, which arrive as stacks of short bullets. Banning all styling would be too much, since code blocks and headings are useful.

For finer control over Markdown on current Claude models, give detailed, explicit guidance. Anthropic's sample wraps it in an `<avoid_excessive_markdown_and_bullet_points>` block, which opens like this:

````text
When writing reports, documents, technical explanations, analyses, or any long-form
content, write in clear, flowing prose using complete paragraphs and sentences. Use
standard paragraph breaks for organization and reserve markdown primarily for `inline
code`, code blocks (```...```), and simple headings (## and ###). Avoid using **bold**
and *italics*.
````

The block then permits ordered or unordered lists in only two cases: truly discrete items where a list is the best option, or an explicit user request for a list or ranking. Otherwise items go into sentences. Depending on the model, a prompt this strict can suppress structure that the content needs.